**Q: In what order should I try fixes when the Claude Messages API returns `end_turn` with nothing in `content`?**

Begin with message structure: remove any text blocks that come right after tool results. Only if empty responses remain should you turn to a continuation prompt, which is the last resort. It goes in a new user message, because retrying without modification won't help. In the Python SDK, with an existing `client` and `messages` list:

```python
if response.stop_reason == "end_turn" and not response.content:
    messages.append({"role": "user", "content": "Please continue"})
    response = client.messages.create(
        model="claude-opus-5-6", max_tokens=1024, messages=messages
    )
```

Skip this prompt if you use async tools and a tool call is still running. That situation has its own async tool procedure for empty responses.